**Changing your address on a Claude Pro, Max or self-serve Team plan**

Suppose a Claude Pro subscriber has moved and needs the address used for tax calculation to change. Because Pro, Max and self-serve Team plans take their billing address from the payment method, the subscriber makes the change there. The steps are to open Settings > Billing, find the current payment method, and click "Update" on its right.